A microbiologist has her container software installed on the department's cluster. Now she wants to tell her pipeline tool which folder to use as its cache, and she wants the setting to be there the next time she opens a shell.

The installation guide of the nextflow-development skill, in Anthropic's bio-research plugin, configures the Singularity cache for Nextflow through the environment variable `NXF_SINGULARITY_CACHEDIR`:

```bash
export NXF_SINGULARITY_CACHEDIR="$HOME/.singularity/cache"
mkdir -p $NXF_SINGULARITY_CACHEDIR
echo 'export NXF_SINGULARITY_CACHEDIR="$HOME/.singularity/cache"' >> ~/.bashrc
```

The first line sets the variable to `.singularity/cache` inside her home directory for the current shell. The second creates that directory. The third appends the same export line to `~/.bashrc`, the bash configuration file, so that later shells pick up the setting as well.